Subscribers and segments, campaigns and sequences, templates, transactional email, and delivery stats are the parts of email marketing that one Claude marketplace plugin lists as its coverage. A user who needs to work with any of these seven areas of Sequenzy email marketing from Claude is served by that plugin, which is named Sequenzy and is made by Sequenzy.